# Runbook: every request through an MCP tunnel fails its TLS handshake

**Applies to:** Claude Enterprise MCP tunnels, and research preview tunnels in claude.ai only on release 3.0.0 or later.

**Symptom:** The proxy, which forwards tunnel requests to your MCP servers, logs `tls handshake failed`.

1. **Count the lines.** One line while the tunnel reconnects is expected and needs no action. A line per request means that Anthropic rejects the proxy's certificate.

2. **Compare fingerprints.** Print the fingerprint of the certificate authority (CA). An Owner (Owner or Primary Owner) opens the tunnel's page from **Organization settings > Tunnels** in claude.ai, where you compare it with **Certificates**. If your own CA was never added, ask the Owner to add it. A revoked or expired CA calls for replacing the tunnel's CA.

3. **Inspect the server certificate.** It may have expired. If you supply your own, it may miss a requirement; check it, then renew it with a certificate that passes.

4. **Read the route name.** An underscore in it is the remaining cause to rule out.

5. **Escalate if the fix doesn't work.** Collect the tunnel client's `doctor` output. On a Helm install named `mcp-tunnel`, with `<pod>` replaced by a pod name, the command is:

```bash
kubectl -n mcp-tunnel exec <pod> -c tunnel-client -- \
  /tunnel-client doctor --config /etc/tunnel-client/config/tunnel-client-config.yaml
```

Logs can contain sensitive data, so review your log lines first. Then send them to your Anthropic account team together with the `doctor` output, the time of the failure, and the tunnel's ID and domain.